A fresh install that replaces a compromised Claude Enterprise MCP tunnel must not pick up the certificate authority (CA) of the old one. That is why the response includes deleting the stored credentials: Secrets on Helm, and the `data/` directory on Docker Compose. Aim the deletion using the cluster context, name, and directory that belong to the install in question.